`EFFORT` is the constant holding the effort level in Anthropic's Python example of an orchestration mode, a Claude API session switch under which substantive tasks are fanned out to parallel subagents by default. The example passes this value at the top level of every request it sends. Placing effort there requires no beta header.

```python
MODEL = "claude-opus-5-6"
EFFORT = "xhigh"
```